A support operations lead supervises an agent session alongside a colleague. The colleague is comfortable following it as terminal text, but the lead would prefer the session viewer she knows from the Console, opened from the same command-line tool.

The ant CLI has a flag for that. Version 1.32.0 added `ant beta:sessions connect`, which follows a Claude Managed Agents session live and lets the user send messages and allow or deny waiting tool calls. Passing `--web` to that command opens the Console's session viewer, served locally:

```
ant beta:sessions connect --web
```

So the lead adds `--web` to the command her colleague already uses and gets the viewer served from her own machine. Anthropic's changelog described both the command and the flag on September 10, 2026.